**If I add a second allowed host, does it need its own injection setting?**

*My Claude Managed Agents environment-variable credential is header-only with one host. I'm adding another and assumed the header/body choice resets per entry.*

There's nothing to set per host. The credential has two independent controls. `networking.allowed_hosts` answers "which hosts can a substituted request target?" `injection_location`, a sibling of `networking` shaped `{header: bool, body: bool}`, answers "which parts of the request get the secret?" That single `injection_location` value applies across all the allowed hosts. With `{"header": true, "body": false}`, every host on the list gets header substitution and none gets body substitution. Make sure the new domain is also reachable in the environment's networking.